**Q: A lot of our people bring their own phones to work, and I've been assuming our Microsoft security policies can cover Claude for Intune on those as well as on the ones we issue. Have I got that right?**

You have. According to Anthropic's October 5, 2026 changelog entry, an organization's IT team can protect Claude for Intune, the separate Claude app for iPhone and iPad, with two Microsoft mechanisms: Microsoft Entra Conditional Access and Intune app-protection policies. Anthropic states that this holds whether the device belongs to the company or to an employee, so an iPhone you issued and an iPad an employee owns can both run the protected app.